Virtual camera effects, branded frames and interactive overlays in Zoom are all made by placing graphics on top of a user's own camera feed. The Zoom Apps SDK offers this through the camera mode of its Layers API. Worked examples for that mode ship with the Zoom plugin for Claude, which lives under `partner-built/zoom-plugin` in the GitHub repository anthropics/knowledge-work-plugins. They are in the plugin's zoom-apps-sdk skill, in the example guide `examples/layers-camera.md`.